**Q: Legal approved the "Linked Billing Beta Terms", but the publish dialog in the Claude Console says "Linked Billing Terms". Same thing? What else will that dialog ask?**

They're the same terms; the dialog just uses the shorter name. When you publish a Linked billing app (a Claude Platform OAuth beta feature), up to three steps can appear, each only when it applies:

1. **Prove your domain:** add the TXT record it gives you where you manage DNS, click **Check**, and click **Continue** once the domain reads **Proven**.
2. **Include your connectors:** this submits connectors with the app's review, so understand that process before selecting any.
3. A checkbox to accept the terms: select it.

Then click **Submit for review** in the dialog.